**`subagents` in `multiagent_20261001` (Claude Managed Agents)**

`subagents` controls whether an agent can spawn session threads. It is a member of the `multiagent_20261001` configuration in the Claude Managed Agents Create Agent request (`POST /v1/agents`, beta, header value `managed-agents-2026-04-01`) and defaults to enabled. Each spawned thread runs one of two kinds of agent. A predefined agent is a saved agent listed in `predefined_agents`. An inline agent is defined by the agent at the moment it spawns the thread and is not saved.

```json
{
  "multiagent": {
    "type": "multiagent_20261001",
    "subagents": {"type": "enabled", "predefined_agents": ["<agent-id>"]}
  }
}
```